**One configuration, two platforms: notes on srt for macOS and Linux**

A settings file for Anthropic Sandbox Runtime (srt), the OS-level sandboxing tool, does not always behave the same way on macOS and Linux. Three areas show the difference.

*Credential files.* The `credentials` option protects environment variables (`credentials.envVars`) and files (`credentials.files`) from being read by the sandboxed command. An entry with `mode: "deny"` has its value withheld. An entry with `mode: "mask"` shows the command a sentinel, and the proxy swaps the real value back in on egress to the hosts in that entry's `injectHosts`, which defaults to `network.allowedDomains`. File masking happens on Linux only; on macOS a masked file is denied instead. Masking itself requires `network.tlsTerminate`, which ensures that the real value leaves only over a verified TLS connection, unless `credentials.allowPlaintextInject` opts out.

*Pseudo-terminals.* `allowPty` is a macOS-only boolean that defaults to false and is not read on Linux or Windows. A command that allocates a pty of its own needs it. When it is on, the seatbelt profile gains `(allow pseudo-tty)` plus read, write and `ioctl` access on `/dev/ptmx` and `/dev/ttys*`.

*Writable-by-default filesystems.* `filesystem.default: "allow"` makes paths that no list names writable, and it is available on both macOS and Linux. On macOS, a `denyWrite` path in this mode also holds through a linked folder. The separate `filesystem.disabled` key interacts with it: `filesystem.disabled: true` ignores every filesystem list, whereas `disabled: false` wins over `"allow"`.